**Remote Control server acting up. How do I get logs out of it?**

Claude Code's `claude remote-control` has three logging flags, all passed after the subcommand. `--verbose` shows detailed connection and session logs. `--debug-file <path>` writes debug logs to the file you name. `-d` or `--debug` turns on debug logging for the server, optionally filtered by category, and needs Claude Code v2.1.282 or later.

```bash
claude remote-control --verbose
claude remote-control --debug-file rc-debug.log
claude remote-control --debug=bridge:api,bridge:work
```

Watch the syntax on the last one: a filter may be passed only in the `=` form, attached directly to `--debug`. Note also that `--verbose` isn't available with the `/remote-control` command used inside an existing session.